A university lecturer updating a software engineering course wonders whether the familiar sequence of development stages she teaches will survive AI, and whether industry leaders expect it to.

Palo Alto Networks, which uses Claude on Google Cloud, offered a view in its Claude Platform case study. Gunjan Patel, Director of Engineering, said: "Software development lifecycle was designed before the AI era, and our CEO's hypothesis is that it's going to change. We probably won't have all these stages and complicated software development processes." The software development lifecycle is the series of stages that software passes through on its way to release. The statement is a hypothesis from the company's CEO, relayed by Patel. At the time, Patel and his team were mapping out how AI will reshape development processes that have remained unchanged for decades.